**Stored numbers that differ from a fresh query**

October's Claude cost saved on November 3 may not equal October's cost queried on November 20. Figures from the beta Usage and Cost Analytics API are open to later change, and there is no cutoff day that settles a month. A different situation is a response with no rows at all. It means that no portion of the requested period has data available when the empty `data` list comes with `data_refreshed_at` set to `null`.